The API Hub at https://developers.zoom.us/api-hub/ is the official documentation for the Zoom REST API. Its OpenAPI endpoint inventories follow this URL pattern:

```
https://developers.zoom.us/api-hub/<domain>/methods/endpoints.json
```

The `build-zoom-rest-api-app` skill in the Zoom plugin for Claude says that most domain files under its `references/` folder are aligned to these `endpoints.json` inventories. It instructs that those files be treated as the local source of truth for method and path discovery.